The `compact_20260112` edit enables threshold compaction (beta header `compact-2026-01-12`), in which the Claude API summarizes older context once input tokens reach a trigger. On a message thread, the edit also has to accompany every request that contains a `compaction` block, the block that holds the summary. A request that carries the block but lacks the edit returns a 400 error. Threads accept the edit only with `pause_after_compaction` set to `true` and no `instructions`:

```json
"context_management": {
  "edits": [{ "type": "compact_20260112", "pause_after_compaction": true }]
}
```